**My case recommendation is still pretty messy. Should I polish it before showing Claude, and what does it judge anyway?**

There's no need to wait until it's polished. In Claude Academy's case practice example, Claude invites the user to share the written recommendation even if it's rough, and offers senior partner-level feedback covering both the analytical approach and the strategic reasoning.

Claude names five things it will look for in that review: analytical rigor, logical structure, data usage, strategic insight, and practical implementability. So once you have tested scenarios in the spreadsheet model and written down a position, send the draft as it stands.